Twenty-odd supplier invoices are open at Hana's bakery, and she can't tell which deserve money this week. Some are overdue, one offers a discount, and several aren't due for a month.

The ap-processor skill in Anthropic's Small Business plugin gives Claude a fixed order for building a payment run, the batch of bills proposed for payment together:

1. **Already late.** Anything past due comes first, with a note on how late it is and any relationship risk.
2. **Early-pay discount worth taking.** These follow, with the discount shown in dollars.
3. **Due within the run window.** The window is normally the next 7 to 14 days.
4. **Everything else.** These bills are held.

Hana's overdue flour invoice would therefore lead the proposal, the discounted bill would come next if the discount is worth taking, and the invoices due next month would wait. She still approves the run herself.